`--project` is not a flag of Claude Code's `claude plugin install` command. Running `claude plugin install <plugin> --project` stops with `error: unknown option '--project'`. The working form passes `project` as the value of `--scope` and names the marketplace, the catalog the plugin comes from, after an `@`:

```shell
claude plugin install <plugin>@<marketplace> --scope project
```